"Visual Specifications" is the first area that the `design-handoff` skill lists for a developer handoff. The skill belongs to the design plugin in Anthropic's GitHub repository anthropics/knowledge-work-plugins. According to the skill, this area has four items: exact measurements (padding, margins, widths), design token references (colors, typography, spacing), responsive breakpoints and behavior, and component variants and states.